**When network settings apply in Claude Cowork**

Network settings in Claude Cowork are applied at the moment a new session is created. If the network access mode is changed, or domains are added to the allowlist, while a conversation is active, that session does not pick up the change. Members on Team and Enterprise plans need to start a new conversation for the updated settings to take effect.